**Agent behavior shifted sometime between Tuesday's and Thursday's deploys. Can I see which memories changed in that stretch?**

Bound the version listing by creation time. In Claude Managed Agents memory stores (public beta), every change to a memory creates an immutable memory version, and `memory_versions.list` accepts `created_at_gte` for the lower bound and `created_at_lte` for the upper bound. You can pass either one or both. In Python, with `window_start` and `window_end` holding your bounds:

```python
for v in client.beta.memory_stores.memory_versions.list(
    store.id, created_at_gte=window_start, created_at_lte=window_end
):
    print(f"{v.id}: {v.operation}")
```

The endpoint is paginated and returns the newest versions first, so the changes nearest Thursday come before the ones from Tuesday.